Reports on campaigns, keywords and search terms, along with the metrics quality score, impression share and ROAS (return on ad spend), can be produced from advertising data supplied through Windsor.ai. Users of Claude, Cowork and Claude Code get this reporting from the Windsor.ai Ads and Marketing Data plugin, whose listing in the Claude marketplace on claude.com names those six subjects.